CREparser Deal Review is a plugin listed in the Claude marketplace for commercial real estate work. It reviews the documents that make up a deal: rent rolls, T12s (T12 operating statements), offering memoranda, loans and leases. The stated purpose of these reviews is screening and due diligence. Its marketplace page offers an "Add to Claude" option and lists two included components, Creparser Deals and deal-review.